GovTribe is an integration listed in the Claude marketplace under the tagline "Search government procurement & spending data." Its job is to let a person search government contracts, awards and vendors directly from Claude. The listing, at https://claude.com/marketplace/plugins/govtribe, carries an "Add to Claude" button and names the tools that GovTribe supplies, among them Search_Federal_Contract_Awards and Search_Vendors.